Priya is building a Windows desktop app for remote piano lessons, and she needs the teacher's face to appear in her window. She wonders who actually draws the pixels, her code or Zoom's.

Either one can. The partner-built Zoom plugin in Anthropic's knowledge-work-plugins GitHub repository has a Windows Video SDK concept page describing two distinct ways the Zoom Video SDK renders video. With the Canvas API, the SDK-rendered path, she supplies an HWND (a window handle) and the SDK renders into it. With the Raw Data Pipe, the self-rendered path, her code receives YUV420 frames and draws them itself.

The page says the choice affects quality, performance and capabilities. It sums up Canvas as "Best quality, zero effort" and the pipe as "Full control, more work."